To have a Claude Code subagent work in a temporary git worktree of its own, add `isolation: worktree` to its frontmatter. Pay attention to the starting point: the default is to branch from the repository's default branch, so the worktree doesn't begin at the `HEAD` of the parent session. A worktree in which the subagent changed nothing may be removed by Claude Code.